**Worked Example: A Week with Incomplete Data**

Consider a hypothetical week handled by the funding-digest skill from S&P Global's partner-built plugin (anthropics/financial-services repository), which builds a one-slide summary of funding rounds. Most deals did not disclose pre-money valuations, one round was a down round priced below the company's prior valuation, and total volume ran at 3x normal.

**Stat cards.** The standard four are Total Raised, # Rounds, Avg Pre-Money Valuation and Largest Round. Because pre-money figures are mostly undisclosed, Claude swaps that card for another metric, such as Median Round Size or # New Unicorns. Every card keeps an `F5F5F5` fill and a thin `D0D0D0` border, with no shadow and no color fill. The 3x volume counts as extreme, so a small colored dot or underline may appear beside that single number.

**Key Takeaways.** Claude writes 3–5 one-line, left-aligned takeaways and adds valuation context where it exists. Each begins with a company logo roughly 0.35" tall. A company without a logo gets a gray circle with its initial in white. The down-round takeaway may open with a small red dot.

**Semantic colors.** That red is `C0392B`, limited to a dot, tag or single-word highlight and never used as a fill or background. Had a new unicorn or an outsized round appeared, muted green `2E7D32` could mark it in the same restrained way. In a week with nothing noteworthy, the slide would carry no color indicators, which the skill considers correct.

**Top Deals table.** The 4–6 most notable deals fill nine columns: Company, Type (Series X), Announced, Closed, Amount ($M), Pre-Money ($M), Post-Money ($M), Lead Investor and Deal Link. Undisclosed valuations show "—". A deal with no available closing date also shows "—" under Closed, and both date columns remain, formatted as `MMM DD`.